**Can I change my project's CLAUDE.md from inside the Claude Desktop app, or do I have to dig it up in an editor?**

You can do it in the app when you're in a local session of the Code tab. Look at the session details panel, the cards beside the chat. If its **Environment** card lists **Instructions** and **Memory**, clicking them lets you read and edit the folder's `CLAUDE.md` and the auto memory stored on your computer. For a saved local environment, opening **Edit environment** is another way in. Two requirements apply: your plan must be Pro, Max, Ultra, Team, or Enterprise, and your Claude Desktop version must be v18.19841.0 or newer.